`ANTHROPIC_WEBHOOK_SIGNING_KEY` holds the `whsec_…` secret of the Anthropic webhook used by the Linear × Claude Managed Agents bridge in `anthropics/claude-quickstarts`. The secret is copied from Claude Console after registering an endpoint under Manage → Webhooks. The endpoint is `<url>/managed-agents/webhook`, where `<url>` is the bridge's public URL, and the events to subscribe to are `session.status_idled` and `session.status_terminated`. It must be registered in the same workspace as the Anthropic credentials that the bridge uses.